**Zoho CRM's `Company` field and company fit (Small Business plugin)**

`Company` is a plain field on a Zoho CRM lead that holds the lead's own company name. Anthropic's Small Business plugin notes in `crm-of-record.md` that HubSpot instead needs the contact's associated company record, a second hop, and that the company-fit scoring dimension silently scores flat when the association is missing. Company fit is therefore more reliable where Zoho is the CRM of record, the one CRM the skills read. Salesforce also has a plain `Company` field on the lead, and on a contact it uses `AccountId` → `Account.Name`.